**Q: Our release pipeline code-signs every binary we ship, and now the Zoom Windows Meeting SDK gives error 105035. I suspect the signing step. Am I right?**

Yes. Error code `105035` is a file signing error. The Windows Meeting SDK troubleshooting guide in the partner-built Zoom plugin (anthropics/knowledge-work-plugins, for SDK v6.7.2.26830) gives its root cause as re-signing protected SDK files or adding new signatures to them. `CptHost.exe` and `zzhost.dll` are two of the eight protected files.

To fix it, skip signing the protected files during your build and deployment process. If the error persists even though those files have not been re-signed, the guide directs you to the Zoom Developer Forum at https://devforum.zoom.us/.